**How to write a multi round-trip MCP tool**

These steps follow SEP-2322 (Multi Round-Trip Requests), a Model Context Protocol proposal created on 2026-02-03 that is now Final. Later protocol changes are not reflected in it, so check the current MCP specification before shipping.

1. **Assume two calls and possibly two processes.** When a tool needs elicitation (more information from the client), the original call ends and the client retries with its answers. Tool code cannot assume that the process that handled the first call also handles the retry. SEP-2322 says SDKs and examples need to support this style.

2. **Rebuild context from the request.** The pattern, in Python-style pseudocode:

```python
def my_tool(request):
  if(request.requestState):
      state = decode(request.requestState)
  if(request.inputResponses):
      additionalInfo = decode(request.inputResponses)

  do_work(state, additionalInfo)
  if(more_info_needed):
    return IncompleteResponse();
  else
    do_more_work()
    return tool_result
```

   Decode `requestState` if it is present, decode `inputResponses` if they are present, and pass both to `do_work`.

3. **Validate `requestState`.** This state travels through the client before it returns. A malicious or compromised client could modify it to change how the server behaves, get around authorization checks, or corrupt server logic. Servers are required to validate it.

4. **Return instead of waiting.** If information is still missing, return `IncompleteResponse()`. Otherwise do the remaining work and return the tool result.

5. **Give each question its own key.** The server's questions go out in `inputRequests`, which is a map, with keys such as `github_login`. A single object told apart by an inner field like the elicitation ID was discussed, but a map makes keys unique by its structure. Neither the SDK nor the application has to check explicitly for conflicts.